**Our admins sign off on security controls. Which Compliance API event covers those sign-offs, and how do I tell which control one is about?**

Those sign-offs are called attestations, and the event is `org_security_control_attestation_updated` in the feed at `GET /v1/compliance/activities`. It appears when an administrator records, changes, renews or clears the organization's attestation for a security control. It also covers attestations that were ended automatically, so not every one of these activities reflects an administrator's action. To see which control is involved, read the `control` string, which holds the control's identifier, for example "oauth_conditional_access".